A release manager keeps retyping the same review instructions in Claude Code and wants teammates to trigger them with a short slash shortcut. A plugin command does this. The plugin-structure skill in Anthropic's claude-plugins-official repository describes commands as Markdown files with YAML frontmatter, stored in the plugin's `commands/` directory:

```markdown
---
name: command-name
description: Command description
---

Command implementation instructions...
```

The frontmatter holds `name` and `description`, and the implementation instructions follow below it. All `.md` files in `commands/` load automatically, and they integrate as native slash commands in Claude Code. In the skill's example, `review.md` gives the `/review` command, `test.md` gives `/test` and `deploy.md` gives `/deploy`. She writes her instructions into `commands/review.md`, and auto-discovery loads the file.